A pharmacist reviewing a medication request disagrees with how one requirement was scored and wants to see the reasoning behind it. The Prior Authorization Review skill in the anthropics/healthcare repository puts that reasoning in the Criterion-by-Criterion Evaluation, the third section of its audit justification document at `outputs/audit_justification.md`. For each coverage criterion it gives five items: the criterion text, meaning the specific policy requirement; the status of MET, NOT_MET or INSUFFICIENT with a visual indicator; a confidence percentage; Supporting Evidence as a numbered list of specific clinical facts from the documentation; and a Clinical Rationale explaining why the criterion was met, not met or insufficient.

She can compare the listed facts with the chart. The skill lets users accept, reject or override any recommendation with documented justification.